**Four Templates Compared: Banking, Research and Wealth Management**

Anthropic's anthropics/financial-services repository includes four Claude Managed Agent templates for the investment-banking, equity-research and wealth-management verticals. They differ in output, in steering event (the text pattern used to direct the deployed agent) and in leaf workers (the subagents each one calls).

| Template | Vertical | Steering event | Workers | Has `Write` |
|---|---|---|---|---|
| `pitch-agent` | investment-banking | `Build pitch book: <target> / <acquirer>, thesis: <text>` | researcher, modeler, deck-writer | deck-writer |
| `market-researcher` | equity-research | `Primer: <sector or theme>, angle: <text>` | sector-reader, comps-spreader, note-writer | note-writer |
| `earnings-reviewer` | equity-research | `Process earnings: <ticker> <period>` | transcript-reader, model-updater, note-writer | note-writer |
| `meeting-prep-agent` | wealth-management | `Briefing pack for <client-id>, meeting <event-id>` | profiler, news-reader, pack-writer | pack-writer |

The banking template, `pitch-agent`, takes comps (comparable companies), precedents and an LBO (leveraged buyout) analysis and turns them into a branded pitch deck.

Both equity-research templates have a note-writer as their writing worker, but they start from different material. `market-researcher` begins with a sector or theme and produces an overview, a landscape, peer comps and an ideas shortlist. `earnings-reviewer` begins with an earnings call and filings, moves to a model update and ends in a note draft.

For wealth management, `meeting-prep-agent` prepares a briefing pack before every client meeting, identified by a client ID and a meeting's event ID.

In all four, the worker in the last column is the only one with the `Write` tool. Anthropic states that these agents draft analyst work product for review by a qualified professional and do not make investment recommendations.